**Code review: a fallback credit error handler in Python**

This helper chooses an action after the Claude API rejects a fallback credit retry. Fallback credit is the beta feature in which a refusal supplies a token that a retry on another model redeems. The function takes the HTTP status and the error message.

```python
def next_action(status, message):
    if status == 400 and "this organization" in message:
        return "use_original_credentials"
    if status == 400 and message.startswith("fallback_credit_token:"):
        return "resend_same_token"
    return "raise"
```

**Comment 1.** The first test misses two platforms. On Amazon Bedrock and on Claude Models on Google Cloud (Google managed), the wrong-organization message finishes with `this account`. Match that ending too and route it to the same action, which is to use the refused request's credentials.

**Comment 2.** The second branch resends the token for every remaining 400. That is wrong for `fallback_credit_token: has already been redeemed; retry without it`. A message thread's token is good for a single use, so this case has to remove the token.

**Comment 3.** It is also wrong for `fallback_credit_token: invalid or malformed`, which signals that the value was changed or cut off. Resending the damaged copy doesn't address that. Send the token as originally received, or omit it.

**Comment 4.** The one case that does call for an unchanged resend falls through to `raise`. `fallback_credit_token: redemption temporarily unavailable` has status 529 and type `overloaded_error`, and it means that the token can't be verified for the moment. Return `resend_same_token` for it while the token's 5 minutes last. Callers that go through an SDK already have that status retried for them.